When content should be trimmed from conversation history by the Claude API itself, ahead of Claude seeing the prompt, the tool is server-side context editing (beta header `context-management-2025-06-27`). Removing old tool results is the job of `clear_tool_uses_20250919`. Managing thinking blocks from earlier assistant turns belongs to `clear_thinking_20251015`. Settings for one are separate from settings for the other, so the two kinds of clearing are tuned individually.